**Decision guide: model, hosting and region scope in Claude in Microsoft Foundry**

A Claude deployment in Microsoft Foundry uses one of two hosting options. Hosted on Azure means an Anthropic-operated service on Azure infrastructure, and Hosted on Anthropic means an Anthropic-operated service on Anthropic infrastructure. The questions below settle the choices before you deploy.

*Do you want Claude Opus 5.6?* In Foundry, `claude-opus-5-6` is hosted on Anthropic only. It also carries a data retention requirement, which you should check before deploying it.

*Do you need Azure hosting or a US Data Zone deployment?* Then Claude Opus 5.6 does not fit, and you should choose a model that is hosted on Azure.

*Which Region scope applies?* **Data Zone** can be selected only for Azure-hosted deployments. It produces a US Data Zone Standard deployment, where inference stays within the United States. Otherwise the scope is **Global**, which is what a Claude Opus 5.6 deployment uses.

*Does your model support both hosting options?* In the new Foundry portal, hosting follows the **Model version** setting. To choose it yourself, deploy with **Custom settings**, expand **Model version settings**, and select the version whose label names the hosting option you want. Deploying with **Default settings** gives such a model Azure hosting automatically.

*Is it a Claude Mythos model?* Foundry accepts two kinds of credentials, API keys and Microsoft Entra ID tokens. For Claude Mythos models, plan on Entra ID tokens.